Every move explanation in a chess-training engine takes a detour. The engine is written in Rust, but to get commentary from Claude it launches a helper script in another language and reads whatever that script prints. The maintainer wants one binary and no helper.

Anthropic's Rust SDK removes the detour. It launched in public beta on December 16, 2026, for calling the Claude API directly from Rust. The crate was published on crates.io as `anthropic`, so one command adds it to the project:

```bash
cargo add anthropic
```

The version number deserves attention. Until the Rust SDK reached version 1.0, minor releases could include breaking changes. For the chess engine, a minor bump of the `anthropic` crate is therefore an upgrade to review and test before shipping, because code that worked with the previous minor release might need changes.